**My Claude Code plugin has an ugly name in the `/plugin` list. I was going to just edit `name` since it's only a label. Any risk?**

Quite a bit, because `name` isn't a label. It's the plugin's identifier, and users refer to it in the `enabledPlugins` and `pluginConfigs` settings keys and when they run `/plugin install`. Change it and every existing install breaks. For a nicer label in `/plugin`, leave `name` alone and set `displayName` in `plugin.json`:

```json
{
  "name": "code-formatter",
  "displayName": "Code Formatter"
}
```

If the identifier truly has to change, add a `renames` map to `marketplace.json` so existing users get migrated.